The maintainer of an event-catering quote builder wants a single set of integration tests for two models, Claude Haiku 5.5 and Claude Fable 5.2. One test alters a guest count in an early message and resends the conversation with its thinking blocks, the model's stored reasoning.

Such an edit fails the prefix check, which verifies that everything before a thinking block is unchanged. Setting `prefix_mismatch_behavior` explicitly lets both models share assertions. Claude Haiku 5.5 (observed 2026-10-14) and Claude Fable 5.2 (observed 2026-11-25 on the Claude API) behaved alike on an edited history: `"error"` returned a 400, and `"drop_block"` dropped the thinking blocks with reason `prefix_binding_mismatch`.

Leaving the field unset breaks the symmetry. In those observations, Claude Haiku 5.5 recorded `thinking_mismatch_allowed` while Claude Fable 5.2 returned a 400. The Claude Haiku 5.5 tests need `thinking: {"type": "adaptive"}`, because `drop_block` is unavailable with thinking disabled.